**`isError` in the result of `app.downloadFile`**

`isError` is the field that an MCP App reads after `app.downloadFile` resolves. `false` means that Claude started the download. `true` means that the app should tell the user the download didn't finish. A rejected promise delivers no result at all, so the app catches the error and reads its message and `code` to find the cause.

```ts
// app is a connected App from "@modelcontextprotocol/ext-apps"; contents holds the files
let message = "Download started.";
try {
  const { isError } = await app.downloadFile({ contents });
  if (isError) {
    message = "The download didn't finish.";
  }
} catch {
  message = "The download couldn't be confirmed.";
}
```